Suppose agents on your self-hosted Claude Managed Agents server must call an MCP server that sits behind an authorization server, and you want your server to fetch a per-agent OAuth access token instead of using one that you hand it. The feature for this is workload authorization grants, abbreviated WAG. It belongs to agent identity and is in beta.